**Q: I assumed the Zoom plugin's Linux Meeting SDK skill is flagged as something a user invokes directly. Is that how it's set up?**

No. In the Zoom plugin from anthropics/knowledge-work-plugins, the `meeting-sdk/linux` skill sets `user-invocable: false` in its frontmatter, the metadata block at the top of its `SKILL.md`. What it declares instead is a list of trigger phrases tied to Linux meeting-bot work:

```yaml
user-invocable: false
triggers:
  - "linux meeting bot"
  - "headless zoom bot"
  - "meeting sdk linux"
  - "zoom raw recording linux"
  - "meeting transcription bot"
  - "zoom docker bot"
  - "pulseaudio zoom"
  - "meeting sdk raw data"
```

The phrases span the skill's main topics: headless bots, raw recording, transcription, Docker deployment and PulseAudio. For an explicit slash workflow about bots, the plugin's README lists `/build-zoom-bot`, which builds bots, recorders and real-time meeting processors.